An organization deciding between ready-made and self-built MCP Servers for its ServiceNow work in Claude has both paths open. Ready-made servers come from ServiceNow App teams and each is specific to a domain, while custom ones are built with platform capabilities the organization's teams already rely on. Both options are part of the ServiceNow connector listed in the Claude marketplace.